Removing a domain from a Claude Tag bundle is a `DELETE` on `/v1/organizations/claude_tag/bundles/{bundle_id}/domains/{domain_id}`. Anthropic's Rust SDK reports the result as `BetaClaudeTagDeletedBundleDomain`, and the method is `delete(DomainDeleteParams)`. That path also accepts `GET` to read the domain and `POST` to modify it, each giving a `BetaClaudeTagBundleDomain`; the matching methods are `retrieve(DomainRetrieveParams)` and `update(DomainUpdateParams)`. A program reaches all of them through the beta chain `client.beta().organization().claude_tag().bundles().domains()`.

```rust
// params is a DomainDeleteParams
client.beta().organization().claude_tag().bundles().domains().delete(params).await
```